### The narrow scope of `ValueError` under eager input streaming

`ValueError` covers just one of three failure cases when a Claude API tool uses eager input streaming, the setting that streams tool input as Claude generates it. The Python SDK raises it only for JSON that it cannot parse at all. The remaining cases raise nothing:

- Truncated input is returned as a partial object.
- Malformed JSON can be returned as a silently truncated object.

An `except ValueError` clause therefore cannot certify an input as complete. Code still checks `stop_reason == "max_tokens"` and validates the parsed input.